Webex for Claude is the Claude marketplace listing for the Webex Suite MCP. According to the listing, this integration gives a user secure access to three kinds of Webex content from inside Claude: meetings, messages and Vidcast videos. The listing's one-line description reads, "Access your Webex meetings, messaging, and Vidcast content securely in Claude."